**I've regenerated the setup token three times and my MCP tunnel setup still returns 403. Isn't a 403 always a token issue?**

Only one kind of 403 calls for a new token. For MCP tunnel setup in Claude Enterprise, read the message that comes with the status:

- **`Permission denied`:** Run setup with a new token. You stored another API key, or your plan or compliance configuration rules out tunnels.
- **`Tunnel management API is not enabled`:** Contact your Anthropic account team.
- **Any other message:** A new token won't help. Check each restriction your organization uses, such as the IP allowlist and Tenant Restrictions. For those two, apply the fixes for `HTTP 403 Forbidden`.

The message appears in the setup component's log, which records `init failed` with the cause.